**Q: I'm new to connectors and a little nervous. Will Claude send out an invoice from Legistry on its own, or does it check with me first?**

It checks with you first. According to the Legistry listing in the Claude marketplace, the connector treats reading and changing differently. Claude calls read-only tools without asking, so looking at your open invoices needs no confirmation. Before every change, though, Claude asks for your permission. The listing gives two examples of such changes: issuing an invoice and sending a signature link. If you ask Claude to review a customer's open items and then bill that customer, the lookup goes ahead directly and the invoice waits for your approval.